**Registering a key or asking for higher limits: what CloudTrail calls it**

Suppose an administrator on Claude Platform on AWS registers an external encryption key, updates a telemetry destination, reads compliance activity, creates a workspace and sends a rate limit increase request. None of these five steps is high-volume, data-plane traffic. Each one is a control-plane operation scoped to the organization. The AWS CloudTrail classification for the IAM actions behind all five is therefore Management events, the counterpart of Data events.